A district IT administrator reads that a reading tutor is built with a large language model (LLM). He has a technical question: while a student is in a lesson, does the software call out to a public model to produce its replies?

For Amira Learning's tutor, Amira, Chief AI Scientist Ran Liu said it does not. In Anthropic's case study Liu stated: "Importantly, Amira never does public LLM inference during student sessions. We are fully FERPA-compliant and committed to protecting student data—we do not send identifiable information to any external machine learning services." Inference here means running a model to generate output.

Liu described how Amira works instead. After each student turn it selects from a curated set of dozens of possible responses, which are pre-generated and carefully reviewed offline using Claude.